**Q: An end customer wants their EFS data in their own bucket, under their own key, not ours. Is that possible on Google Cloud, and how do we start?**

It is possible, and the first step is to ask your Anthropic account team for the full steps. For Enterprise Frontier Safeguards (EFS, in beta) on Claude Models on Google Cloud (Google managed), you then set the customer's key and bucket on their user profile, the record whose ID you send with their requests. The data controls API, which is also in beta, is how you apply those settings.

This arrangement changes where reviews land. Safety Cases, which appear when automated review finds possible misuse, go to that end customer's bucket.